`C:\Windows\System32\config\systemprofile` is an example of another account's folder that can turn up in the path of Claude Desktop's per-user OpenSSH client on Windows. A path like that means that the tool that wrote `sshClientPath` expanded the `%LOCALAPPDATA%` variable. A per-user client, available with Claude Desktop 4.4212.0 or later, needs machine policy (`HKLM\SOFTWARE\Policies\Claude`) to hold the unexpanded path as a `REG_SZ` value, not `REG_EXPAND_SZ`. After writing the value, read it back from the registry to confirm that it still starts with `%LOCALAPPDATA%\`.